Prompt caching, the feature that lets developers cache frequently used context between Claude API calls, changed status in an update that Anthropic dated December 17, 2024. According to that update, prompt caching was Generally Available on the Anthropic API. On two other platforms, Amazon Bedrock and Google Cloud's Vertex AI, the same update said it was available in preview.